# Design note: why the SSH host allowlist belongs in two places

In the Code tab of the Claude Desktop app, an SSH session runs Claude Code on a remote host. Administrators limit the reachable hosts with the managed setting `sshHostAllowlist`. Claude Desktop v3.1623.0 or later reads the key from two places: server-managed settings, which Desktop fetches, and Claude Code's MDM policy or managed settings file on the computer. Normally a host must match each list that is set.

**Decision:** publish an identical list in server-managed settings and on every computer.

**Reasoning:** users aren't always held to both lists. These cases show why.

1. *The period after launch.* Each time the app starts, some time passes before Desktop has fetched server-managed settings. With no list on the computer, Desktop can allow any host during that period. From v4.16336.0, Desktop also checks hosts against a copy of the server-managed list from an earlier fetch, if it has one under 30 days old. That copy isn't a dependable control, because users can delete or edit it.
2. *A different sign-in.* When someone signs in to another organization or to a personal account, Desktop doesn't get your server-managed list, so a list has to be kept on the computer.
3. *Merged sources.* When `managedSourcesBehavior` is `"merge"` in the highest-ranked managed source, Desktop combines the server-managed list with the computer's. A host that appears in just one of them can then be allowed.

The first two cases call for a list on the device, and the third calls for the lists to match. One list, copied to every source, handles all three.